**Q: Working in claude-quickstarts. My Managed Agent has the `metadata.anthropic_cookbook` tag. I believe its sessions don't need their own. Correct? Any gotchas with the value?**

Correct. According to the repository's CLAUDE.md guide, sessions inherit the tag from their agent, so session metadata needs nothing.

The gotcha is the shape of the value. The tag takes the form `claude-quickstarts/<quickstart-directory>`, for example `claude-quickstarts/chat-sdk`, and it lets maintainers see which quickstarts people run. CLAUDE.md says to use lowercase letters, digits and hyphens only. A value in any other shape is ignored for attribution, and no error appears to warn you. A capital letter or an underscore would therefore go unreported, so check the value yourself.